Marta, a sound designer, made a rainy-day theme for Claude Code and set its background noise loud, figuring people would turn the volume down when they switched the sound on. A colleague loaded it and got a blast of noise without touching anything.

Her theme is a mod (a plugin with code) that passes `sound` to `$.theme.set`, which needs Claude Code v2.1.329 or later in the Desktop app's Code tab. Theme sound starts off, and the user enables it with the speaker button in the session's title bar. From then on it stays on for other sessions and other themes on that device, until the user turns it off, signs out, or switches accounts. Her colleague had enabled it for an earlier theme.

Marta should pick a `gain` (a layer's loudness, 0 to 1) that is comfortable the moment the theme loads:

```javascript
const sound = {
  ambience: {
    layers: [{ wave: 'brown', drone: true, gain: 0.2 }],
  },
}
```